**End dates under a comment-related refusal**

An attestation's end date on the Security posture page in claude.ai stays fixed when a renewal is refused over a hidden or unloaded comment. The attestation ends on that date, even if the member is still waiting for an answer. Anthropic continues to store both the ended attestation and its comment. Reaching the end date does not lift the refusal.